A data warehouse administrator gets requests from several departments to let an AI assistant query company data. She wants each department to see only its own portion, without writing a custom permission layer.

Carvana, the online car retailer, solved this with Claude Tag, according to Anthropic's case study. Claude Tag, which works in Slack, can run under its own scoped identities, meaning identities with limited access. Carvana set up one connection to its cloud data warehouse, plus separate identities that give individual teams their own slice. That handling of access is what let Carvana deploy Claude Tag everywhere. Alex Devkar, SVP of Engineering and Analytics, said: "Claude Tag gives us the flexibility to provide teams with access to the data they need while maintaining appropriate controls. Previously, we would have had to build and maintain those protections ourselves."